**Q: Tried declaring `"type": "sdk"` for an MCP server in `~/.claude.json`. Claude Code skips it. Bug?**

It's intended behavior. An in-process `"type": "sdk"` server for the Model Context Protocol (MCP) can be registered only by an SDK host application, such as an Agent SDK application or the desktop app. When Claude Code finds a `"type": "sdk"` entry in `.mcp.json`, `~/.claude.json`, or settings, it skips the entry and reports:

```
Skipped — MCP server "<name>" declares type "sdk", which only an SDK host application can register
```

Moving the entry among those three locations won't change the result. If the server must be an in-process `sdk` server, the SDK host application has to register it.